An unreachable customer-managed encryption key (CMEK) is one that Anthropic can't contact, for example because your key management service (KMS) has an outage. Claude requests that store data under the key might still succeed for up to 1 hour. After that, they fail until Anthropic can reach the key again. On Claude Enterprise, the affected requests include messages in chat and in voice mode.